**Watch your alerts** and **Join incident channels** are the two ways of working that Claude Tag on-call setup offers on the Team and Enterprise plans. With **Watch your alerts**, Claude watches the organization's monitoring tools and posts what it finds in a Slack channel chosen for that purpose. With **Join incident channels**, Claude joins the selected incident channels and investigates alongside the team without waiting to be tagged. An organization can use either one or both.